A data engineer's requests to Claude in a Slack channel normally run in an environment an admin chose, with a setup script and environment variables ready. The week an outside analyst joins the channel as a guest, new sessions start without those variables, and he suspects a broken configuration.

The configuration is intact. The channel's **How should Claude work in channels with guests** setting in Claude Tag is **Channel only**, which takes effect on the **New** Claude Tag version. Under that value, a session in a channel with a guest runs on the standard environment. The environment set on the scope (the channel, its workspace, or the **Slack** page) is skipped, so its setup script, environment variables, and network access level don't apply while the guest is present.

Once no guest is in the channel, new conversations get the scope's full access again.